**Decision guide: which parameter fits a TRES Finance ledger request**

This guide follows the tres-ledger-link skill in the TRES Finance plugin for Claude Code, which writes filtered URLs for the TRES Finance ledger.

**Is the request for the Transactions tab?** If it concerns Accounting, Roll Forward, Pivot Tables, Cost Basis or Trial Balances, Claude is to stop and tell the user that the skill does not cover that tab. Otherwise, continue.

**Whose account is being filtered?** All of these take comma-joined values.
- A wallet owned by the organization: `internalAccounts`, with numeric database IDs.
- A wallet group: `tags`, with group IDs, or `no-label` for unlabeled.
- An external sender or receiver on a sub-transaction, named contact or not: `thirdPartyAccounts`, with the raw address.
- A contact group: `customNameLabelTags`, with group IDs.
- An unidentified address: `addresses`, with the raw string.

**Does status, type or direction matter?**
- Status goes in `transactionView`: `onlyReady`, `onlyPending` or `onlyDeleted`, in place of the default `readyPending`.
- Type goes in `transactionType`, which accepts any of `isManual` and `onlyPlug`.
- Counter transfers use `missingCounterMatchedTransfers`, where `true` means no counter transfer, `false` means one exists and `all` is the default.
- Direction uses `balanceFactor`, usually with one value: `1` is inflow and `-1` is outflow.

**Is there an amount limit?** Use `amountBetween` in the shape `<min>,<max>`, alongside a single asset ID in `amountAsset`. The one comma is mandatory even when a side is blank:

```
amountBetween=100,500
amountBetween=100,
amountBetween=,500
```

The lines mean a range from 100 to 500, at least 100, and at most 500.